**Typed, raw and binary results in the Anthropic C# SDK**

Calls to the Claude API from the Anthropic C# SDK follow one pattern. You construct an instance of a `Params` class describing the request, hand it to the matching client method, and receive the response deserialized into a C# class. Creating a message is the standard case: `client.Messages.Create` accepts a `MessageCreateParams` and gives back a `Task<Message>`.

```csharp
using Anthropic;
using Anthropic.Models.Messages;

AnthropicClient client = new();

MessageCreateParams parameters = new()
{
    MaxTokens = 1024,
    Messages = [new UserMessageParam { Content = "Hello, Claude" }],
    Model = Model.ClaudeOpus5_6,
};

var message = await client.Messages.Create(parameters);
```

Two variations change what comes back. The first is chosen by the caller. Placing `WithRawResponse` in front of any HTTP method call on a client or service exposes the HTTP layer, meaning the status code, the headers and the raw body:

```csharp
var response = await client.WithRawResponse.Messages.Create(parameters);
var statusCode = response.StatusCode;
var headers = response.Headers;
```

The underlying `HttpResponseMessage` is reachable through the `RawMessage` property.

The second variation belongs to the method itself. Some API responses, such as non-JSON data, shouldn't necessarily be parsed, so the SDK has binary methods that return `HttpResponse`. `client.Files.Download` is one: it still takes a `Params` object, `FileDownloadParams` from `Anthropic.Models.Files`, but its result is binary.

The SDK's types are designed for convenient use of the documented API. That typing does not confine you to it, since the C# SDK also supports working with parts of the API that are undocumented or not yet supported.